A developer who maintains a CLI or SDK may want people to pick up the matching Claude Code plugin when they set up the tool. The way to do that is to list the plugin in a marketplace (a JSON catalog of plugins and their fetch locations) and hook into the tool's own installation. The installer can execute the needed commands, or a post-install message can display them for the user to run. Adding the marketplace comes first and installing the plugin comes second:

```bash
claude plugin marketplace add <source>
claude plugin install <name>@<marketplace>
```